**Q: I think per-tool overrides in the Anthropic Terraform provider's agent toolset only cover file and shell tools, not the web ones. Is that so?**

That is mistaken, because the web tools are included. On the `anthropic_beta_agent` resource, the list `tools.agent_toolset_20260401.configs` holds per-tool configuration overrides, and it accepts blocks for eight tools: `bash`, `edit`, `glob`, `grep`, `read`, `web_fetch`, `web_search` and `write`. Both `web_fetch` and `web_search` have their own override block, just as `bash` and `write` do. Every block is optional, so you list only the tools that you want to override. Settings meant for all tools in the set belong in the sibling attribute `default_config`.